**`cleanup()` in the TypeScript MCP client**

`cleanup()` is the method that closes the server connection in the TypeScript chatbot client from the Model Context Protocol (MCP) "Build an MCP client" tutorial:

```typescript
async cleanup() {
  await this.mcp.close();
}
```

Here `this.mcp` is the client's MCP connection to the server it launched. The key used to leave the chat determines whether shutdown is orderly. Ctrl-D closes the input and ends the chat loop, so the client shuts the server down before exiting. Ctrl-C stops the client at once.